`RTMSManager.MEDIA.AUDIO | RTMSManager.MEDIA.TRANSCRIPT` is the JavaScript expression that requests audio plus transcript in Zoom RTMS. Media types in RTMS are bitmask values, with audio equal to 1 and transcript equal to 8, so the bitwise OR `1 | 8` evaluates to `9`. The partner-built Zoom plugin for Claude shows it this way in its RTMS media-types reference:

```javascript
const mediaTypes = RTMSManager.MEDIA.AUDIO | RTMSManager.MEDIA.TRANSCRIPT;  // 9
```